Nothing on the public internet can reach the host where a shipyard's SPIRE OIDC Discovery Provider serves its signing keys. The developer of a parts-catalog assistant still needs the SPIRE-issued tokens (JWT-SVIDs) to be accepted by the Claude API.

Workload Identity Federation offers `inline` mode for this case. The developer fetches the JSON Web Key Set (JWKS) from inside the network:

```bash
curl https://oidc-discovery.prod.example.com/keys
```

Then the federation issuer is registered with the contents of the returned `keys` array:

```json
"jwks": {"type": "inline", "keys": [...]}
```

In this mode Anthropic never tries to contact `issuer_url`. It uses the value only for comparison with the token's `iss` claim. The cost is upkeep: SPIRE rotates its JWT signing keys, by default every 24 hours, and the inline keys must be updated at each rotation. Stale keys that are left registered stay trusted indefinitely.